The server certificate of a Claude Enterprise MCP tunnel belongs to the proxy in the tunnel stack, the software deployed for the tunnel. Who looks after it depends on the certificate option. Under the setup token option, the stack's setup component issues and renews it. The same is true under "your own CA", even though you created the certificate authority (CA). Under "your own server certificate", the setup component is out of the picture for this job: you issue the certificate, check it and renew it.